**The `offline_access` scope in Claude Desktop's MCP sign-in**

`offline_access` is a scope that Claude Desktop adds to the authorization request for a managed MCP server so that the authorization server issues a refresh token. The app adds it when two conditions both hold: the request carries a scope, and the authorization server's metadata lists `offline_access`. An administrator who wants different scopes sets `oauth.scope` and `oauth.appendOfflineAccess` on the server's entry.